The "skill-creator" skill gives interactive guidance for building a new Agent Skill, meaning a folder of instructions, scripts, and resources that Claude can load when needed. With it, Claude asks about the user's workflow, generates the folder structure, formats the `SKILL.md` file, and bundles the resources the skill needs. Anthropic states that no manual file editing is required.